**Q: I run a small marketing team on Claude's Team plan. Is Claude Design an Enterprise-only thing, and what does it actually make?**

It isn't limited to Enterprise. Claude Design is available on Free, Pro, Max, Ultra, Team, and Enterprise plans. On Team and Enterprise plans it's on by default.

As for what it makes, Claude Design lets your team create on-brand designs, prototypes, and interactive microsites through conversation with Claude. The on-brand part depends on setting up a design system first, which captures your brand, typography, color palette, and component patterns. Without one, the designs are functional but generic. If your marketers want presentations, those have their own tool, Claude Slides.